**I'm about to add a block rule to one of our Claude Tag Bundles, and we run in an Anthropic-hosted environment. That will also stop Claude's fetch tool and its GitHub traffic, right?**

No, those are the exceptions. Create Bundle Domain, a beta Claude API endpoint, allows or blocks requests in the sessions that can use the Bundle:

```
POST /v1/organizations/claude_tag/bundles/{bundle_id}/domains
```

In an Anthropic-hosted environment, however, the rule does not apply to Claude's fetch tool. It also does not apply to API requests and Git operations on GitHub. The exemption holds for allow rules as well as block rules created through this endpoint in such an environment.